**Q: Can't Claude just attach my mapped `Z:\` drive by itself when it needs it? Having to do it manually in Claude Desktop on 3P on Windows feels like a bug.**

It's a security boundary. In Claude Desktop on third-party (3P) on Windows, the agent cannot attach a network-drive path on its own, and only you as the user can do so.

You have two ways to grant access. Choose the folder in the folder picker, or click **Allow** if Claude Desktop asks whether the agent may access that folder. Attaching makes it a workspace folder, one that the agent can work in during the session. The share has to be mapped to a drive letter, because raw UNC paths such as `\\server\share` aren't supported.